The zoom-rest-api skill, part of the Zoom plugin for Claude in anthropics/knowledge-work-plugins, appears twice in the plugin's "User and Meeting Creation Chain" guide. In the first position it creates the Zoom user account, and in the second it creates the meeting for that same user. The guide lists one further skill, webhooks, as optional; its job in the chain is to receive the event signalling that the user has been activated.